Two colleagues at an agency each had Claude Code counting down to a claude.ai usage limit reset, and both then switched off **Continue automatically at usage limit** in `/config`. Hana's countdown vanished. Diego's kept going, and he suspected a bug.

The difference is who started the wait. In Claude Code v2.1.234 or later, a wait for a usage limit reset can begin in two ways: Claude Code starts it on its own, or a person picks it from the `/rate-limit-options` menu. When the setting turns off, or when the reset moves past 24 hours away, Claude Code ends only a wait it started on its own. That was Hana's case.

Diego had picked his wait from `/rate-limit-options`, so it keeps counting down through either change. To stop it, he can press `Esc` at an empty prompt or press `Ctrl+C`.